A digital signage company fills a lobby screen's forecast tile from whatever lookup Claude requests. A chatty reply leaves the tile blank, and two lookups overwrite each other, so the Python service needs one call every time.

With the Claude API's Python SDK, combine `tool_choice` type `any` with `disable_parallel_tool_use`, which together mean exactly one tool call:

```python
client = Anthropic()

response = client.messages.create(
    model="claude-opus-5",
    max_tokens=1024,
    tools=[{
        "name": "get_weather",
        "description": "Get the current weather in a given location",
        "input_schema": {
            "type": "object",
            "properties": {"location": {"type": "string"}},
            "required": ["location"],
        },
    }],
    tool_choice={"type": "any", "disable_parallel_tool_use": True},
    messages=[{
        "role": "user",
        "content": "What is the weather in San Francisco and New York?",
    }],
)
print(response.content)
```

Even with two cities named, the response holds a single call. The request succeeds because Claude Opus 5 supports forced tool use. Sent to a model without that support, the `any` type returns a 400 error; there, `auto` with the same flag allows at most one call.